"Matter type" and "Key facts" are two sections of the `matter.md` template in the commercial-legal plugin's matter-workspace skill (anthropics/claude-for-legal). Matter type takes one of seven values together with a one-line rationale:

```markdown
[vendor MSA | customer agreement | NDA | SaaS subscription | amendment | renewal | other — with one-line rationale]
```

Key facts runs 2–5 sentences. They cover what the matter is about, who the stakeholders are, what is at stake, and what makes the matter different from the default playbook.